Your AWS KMS key may not appear in the list that the Claude Console offers under **KMS key ARN** on Claude Platform on AWS. Pasting the key's own ARN solves this, through the **Enter ARN manually** option, provided the key isn't multi-Region and the ARN isn't an alias ARN. A **Display name** is required as well before you click **Add**. All of this follows **Add key**, the button for adding customer-managed encryption keys (CMEK).